`/financial-statements` and `/variance-analysis` are two skills in the Finance plugin for Claude Cowork. `/financial-statements` generates an income statement, a balance sheet and a cash flow statement, with period-over-period comparison and variance analysis. `/variance-analysis` decomposes financial variances into their drivers and supplies narrative explanations and waterfall analysis.